**My daily and hourly reads from the Claude usage analytics endpoint use the same start and end times, yet the totals differ. Which one is wrong?**

Possibly neither, since the two reads may cover different periods. The Usage and Cost Analytics API (beta) rounds both `starting_at` and `ending_at` down to a UTC bucket boundary. When no `time_bucket_width` is set, it rounds down to the hour. Send 14:30 UTC, and a `1d` read moves that end back to midnight while a `1h` read moves it to 14:00.

To compare two reads, choose a start and an end that neither read will shift. If one of them uses `1d` buckets, put both ends on UTC midnight, which is also an hour boundary and so stays fixed in the hourly read.